With the allowlist enabled, a script that manages it has to send from an address already on the list, and an IPv4 range doesn't cover IPv6 traffic or the reverse, since each needs a separate range. In that state the Claude Admin API (beta) looks at a submitted list only to see that the sender's own address survives. With the allowlist disabled, even that test isn't made. This is the whole of the lockout checking done by `POST /v1/organizations/ip_allowlist`.